Path C, the disclosure schedule, is the fallback in the `--contracts` mode of the integration-management skill in Anthropic's claude-for-legal corporate-legal plugin. It applies if neither a connected contract repository nor an uploaded list is available. The skill tells Claude to read the Material Contracts schedule from the disclosure schedules of the purchase agreement that was uploaded during `--init`. That schedule yields the minimum list, meaning parties and contract types, so the assignment clauses will need manual review.